Twenty-one tools appear on the Claude marketplace listing of one Claude Desktop extension for the Things task manager. For adding new items, the set contains `add_todo` and `add_project`; for changing existing ones, it contains `update_todo` and `update_project`. These four creation and update tools, together with 17 others, belong to the extension named Things (AppleScript).